An administrator who wants Claude Code to refuse to launch on a version that is too old or too new sets an approved range in managed settings with `requiredMinimumVersion` and `requiredMaximumVersion`. If the goal concerns updates rather than startup, namely keeping auto-update from installing a release lower than the organization's minimum, the key to deploy is `minimumVersion`.